Someone on Claude's Free, Pro, Max, or Ultra plan who wants a copy of their conversations, their account's user data, and the voice recordings they shared with Anthropic can get all three through a data export. One category is missing from that copy: the original files uploaded to Claude. A person who attached a spreadsheet to a chat, for instance, won't find that spreadsheet file in the exported data.